**Am I right that the early captions from Zoom Video SDK live transcription on Windows are fine to show on screen but shouldn't be treated as settled text?**

Yes. The Zoom plugin's Windows Video SDK guide, in the anthropics/knowledge-work-plugins repository, notes: "Interim results allow real-time display but may be revised." An interim result is a message of type `ZoomVideoSDKLiveTranscriptionOperationType_N`, and its text can still change. A final result carries the type `ZoomVideoSDKLiveTranscriptionOperationType_Complete`.

The guide's C++ example follows this split. Its `OnMessageReceived` method prints each caption it receives and adds "(final)" to completed ones, while the message handler saves a transcript line only when the message is final.